**How the Model Context Protocol Project Is Governed**

The Model Context Protocol (MCP) is an open standard, and the project behind it runs under a formal governance model. That model has two aims: decisions should be made transparently, and the community should be able to take part.

Technical governance is hierarchical, a shape that MCP shares with Python, PyTorch and other open source projects. It has four roles:

| Role | Scope |
| - | - |
| Lead Maintainers (BDFL) | Final decision authority |
| Core Maintainers | Overall project direction |
| Maintainers | Working Groups, SDKs, components |
| Contributors | Issues, pull requests, discussions |

BDFL stands for Benevolent Dictator for Life. Working Groups are the groups that develop concrete solutions for MCP. Read from the bottom up, the table describes a widening scope: a Contributor files issues and opens pull requests, a Maintainer drives one part of the project, Core Maintainers oversee both of those groups, and Lead Maintainers have the last word.

People fill these roles, and companies do not. No seat is reserved for any specific company, and membership is tied to the individual rather than to the employer. What the project expects from every maintainer is a strong bias towards MCP's design philosophy.

Transparency has a concrete home in a Discord server shared by all maintainers, at https://discord.gg/modelcontextprotocol. A maintainer group is free to choose additional communication channels, on one condition: every decision, together with the discussion that supports it, must be recorded and made transparently available on that Discord server.